`doctor` is a command of the tunnel client in the Claude Enterprise MCP tunnel stack, and it shows how the client connects to Anthropic. On a Docker Compose install, run it from the deployment directory:

```bash
docker compose exec tunnel-client /tunnel-client doctor --config /etc/tunnel-client/config.yaml
```

Its output is what you use to check that the client goes through your network's HTTP forward proxy.